Where do model requests run for a Claude Managed Agents agent that never specified a geography? They follow the workspace setting. For example, in a workspace whose default is `"us"`, an unpinned agent uses US inference, and in one whose default is `"global"`, it uses global routing. The rule is that an agent lacking an `inference_geo` pin in its model configuration takes the workspace's default inference geo, applied request by request.